Four models that support SDK-level refusal retries on the Claude API are missing from the Amazon Bedrock list: Claude Sonnet 5.6, Opus 5.6, Mythos 5.2, and Fable 5.2. What Amazon Bedrock does cover, as distinct from its bedrock-runtime variant, is Claude Fable 5.1 and 5, Claude Mythos 5.1 and 5, Claude Opus 5.5 and 5, Claude Sonnet 5.5, and Claude Haiku 5.5. The feature in question is client-side fallback, a beta middleware for the Messages API.